**`tool_use_rewritten` in the Claude API diagnosis header. Where do I look?**

Look at whatever touches tool calls between receiving and resending them. The pattern (kind `blocks_modified`) comes from preserved thinking, which checks that the history before a replayed `thinking` block is unchanged. It means an earlier `tool_use.input` came back re-encoded or normalized. Input normalizers and `to_dict` calls on tool calls are the usual culprits.

Send `tool_use.input` back exactly as you received it. If your tool needs cleaned-up arguments, normalize a copy and use that copy only for execution. In Python, with `block` as the stored `tool_use` dict and `normalize` and `run_tool` as your own functions:

```python
import copy

args = normalize(copy.deepcopy(block["input"]))
result = run_tool(args)
# block["input"] is untouched and is replayed as received
```